**Picking up yesterday's conversation**

Each morning Farid's research script starts from nothing, so he has been saving old answers to a text file and pasting them into the next prompt. In the Python Agent SDK, `query()` begins a new conversation on every call unless told otherwise.

The session fields of `ClaudeAgentOptions` handle this. `continue_conversation` (default `False`) continues the most recent conversation, and `resume` takes the ID of a session to resume. `session_id` sets a specific ID, must be a valid UUID, and can't be combined with `continue_conversation` or `resume` unless `fork_session` (default `False`) is also set.

The remaining session fields are `resume_session_at`, `resume_drops_turn`, `session_store`, `enable_file_checkpointing` (default `False`), `session_store_flush` (default `"batched"`) and `load_timeout_ms` (default `60_000`).

```python
import asyncio
from claude_agent_sdk import query, ClaudeAgentOptions


async def main():
    options = ClaudeAgentOptions(continue_conversation=True)
    async for message in query(prompt="Carry on with the summary", options=options):
        print(message)


asyncio.run(main())
```